A two-person team is building a contract-drafting assistant, and the product brief says only "use the most powerful Claude there is." The engineer needs a string to put in the request and does not want to make one up, because an incorrect model ID causes an API error.

On the Claude API, a request for the "most powerful" or "most capable" model resolves to Claude Fable 5.2, whose model ID is `claude-fable-5-2`. A teammate who says "fable" or "fable 5.2" means this same ID. The engineer can confirm the name and limits through the Models API, which returns live data about a model. In the Python SDK:

```python
m = client.models.retrieve("claude-fable-5-2")
m.display_name
m.max_input_tokens   # context window
m.max_tokens         # max output tokens
```